Plugins for Claude are powered by the Model Context Protocol, abbreviated MCP. According to Anthropic's Claude partners page, claude.com/partners, they let Claude work with a user's tools, databases, and applications and give that user more relevant responses. Anthropic says there is a variety of plugins to choose from.